No exception came from the parsing call, but the next line of a library-catalog tool failed because the book record was `None`. The tool calls `client.messages.parse()` in the Python SDK, which returns Claude's structured outputs JSON in `parsed_output`, and it reads the title straight away.

Models later than Claude 5.5 can stop with `schema_enforcement_failed` when a response doesn't match the schema, and `content` can then be empty. If `content` has no `text` block, `parsed_output` is `None` in Python and `null` in TypeScript. Check the stop reason before reading it, and use the value only when `stop_reason` is `end_turn`.

A different symptom appears when the JSON is present but cut short: `parse()` raises `pydantic.ValidationError` in Python or `AnthropicError` in TypeScript, so the tool should catch that too.